**I'm new to this and on Windows. What has to be on my machine for the Claude Security plugin? Do I need to install a pile of Python packages?**

Windows is fine: the Claude Security plugin for Claude Code runs on Linux, macOS, or Windows. You do need Python 3.9 or later, and it must be available on your `PATH` under the name `python3`. Check it from a terminal:

```bash
python3 --version
```

If that prints 3.9 or higher, the Python requirement is met. No extra packages are involved, because the plugin's tooling uses only the Python standard library. Git is needed as well if you want change scans or patches.